**Approving where plugins come from**

Priya runs platform engineering at a logistics company and wants developers to get Claude Code plugins only from a catalog her team maintains. Two managed settings, the policy every machine in the organization reads, control this: the `strictKnownMarketplaces` allowlist and the `blockedMarketplaces` blocklist. A marketplace is a catalog of plugins, and its source is the git repository, URL, or local path that Claude Code fetches it from.

```json
{
  "strictKnownMarketplaces": [
    { "source": "github", "repo": "your-org/approved-plugins" }
  ]
}
```

Both lists compare against the source of the marketplace that a plugin comes from. They never look at the plugin's own entry inside that marketplace, so Priya writes rules about repositories, URLs and paths, not about individual plugin listings.